`claude_file_id` is the only path parameter of the Compliance API endpoint `DELETE /v1/compliance/apps/chats/files/{claude_file_id}` in the Claude API. It is a string holding the file's tagged ID, an identifier of the form `claude_file_abc123`. With that example value, the request path becomes:

```
/v1/compliance/apps/chats/files/claude_file_abc123
```

The file named this way is deleted permanently, and the deletion cannot be reversed.